The client-report skill in Anthropic's anthropics/financial-services repository devotes Step 7 of its workflow to planning notes. They record progress toward the client's financial goals, with retirement and education given as examples, along with any plan changes or recommendations, upcoming action items and the next review date. The notes fill one page of the client performance report.